**Several repair steps say "an Owner opens the tunnel's page." Is that only the Primary Owner, and where is this page for a Claude Enterprise MCP tunnel?**

Both roles count: someone who is an Owner or the Primary Owner can do it. In claude.ai, they go to **Organization settings > Tunnels**, at https://claude.ai/admin-settings/tunnels, and open the tunnel's page from there.

When you're correcting a wrong domain or ID, you'll need that person more than once. They read the right values on the correct tunnel's page, provide a connect token or setup token when one is required, and look for your certificate authority (CA) on that page.